**Q: Our study has no interim analyses. I take it Anthropic's clinical-trial-protocol skill then leaves monitoring committees out, since nothing could end the trial early?**

That is mistaken, because safety oversight stays in the protocol. With no interim analyses, the skill (anthropics/healthcare repository) has protocol Section 9.4.6 state that there are no formal efficacy or futility analyses and that the study continues to full enrollment unless safety concerns arise.

Investigators monitor safety continuously. A DSMB (data and safety monitoring board) or SMC (safety monitoring committee), operating under a charter, reviews aggregate data at a frequency that the protocol states. The DSMB may recommend termination, so the trial can still end before full enrollment on safety grounds.